`timeout` takes a value in seconds in the Anthropic Ruby SDK, and it has two scopes. On the client it becomes the default for all requests, and inside `request_options` it applies to a single request. Whichever place you use, a stream that runs longer than the value is ended too.

```ruby
anthropic = Anthropic::Client.new(timeout: 20)

anthropic.messages.create(
  max_tokens: 1024,
  messages: [{role: "user", content: "Hello, Claude"}],
  model: :"claude-opus-5-6",
  request_options: {timeout: 5}
)
```